**Turning on a second feature in an app that already caches prompts**

A service has used prompt caching on the Claude API for some time, and its maintainers now want Claude to reason before answering. Their planning should include one more question: what will invalidate the prompt cache once that capability is active? Claude Platform answers it with specific rules, because the capability being added is thinking, and thinking interacts with prompt caching. Those invalidation rules belong to the same topic as the rules for how thinking counts against the context window.